**Questions a support lead asks before approving a Claude ticket router**

*Our test script already reports accuracy and cost. Is that a finished evaluation?*

No. A ticket router on the Claude API, such as one that sends each ticket to `claude-haiku-5-5` and reads back an intent (the label for what the customer wants), can give you accuracy and cost per classification. Those values say nothing about readiness until clear thresholds and benchmarks define a good result. With thresholds fixed, you can judge impartially, over many tickets, which method serves you best and what has to change to meet your requirements.

*What could those thresholds be?*

One example pair uses 100 tests. Accuracy should reach 95 percent, and cost per classification should fall by 50 percent on average relative to the routing method you use today. The cost target is relative, so you need the cost of your current method in order to apply it. These figures are examples, and your own requirements set the real ones.

*What if standard prompt engineering and guardrails leave us short?*

Complex scenarios have three further strategies to consider. You can arrange several classifiers in a taxonomic hierarchy, which is a tree of categories and subcategories. You can store labeled examples in a vector database and pull the relevant ones with similarity search. You can also write the prompt to handle the edge cases that you expect.

*Is there a measured result for any of them?*

Retrieval has one. Anthropic's classification recipe (https://platform.claude.com/cookbook/capabilities-classification-guide) details the vector database approach, which has been shown to raise accuracy from 71 percent to 93 percent. That end point is still two points under the example 95 percent threshold, so run your own tests after adopting it.